A florist's ordering agent opens the wholesaler's desktop client and stops at a sign-in box. The developer wants to know where the account details should go.

With the Claude API's computer use tool (`computer_toolset_20260801`, supported on Claude Opus 5.5), there is a risk to weigh first. Using computer use inside applications that require login increases the chance of bad outcomes from prompt injection. Anthropic's "Mitigate jailbreaks and prompt injections" guidance should be reviewed before any credentials are handed to the model.

If the login is needed, the username and password go in the prompt, wrapped in XML tags such as `<robot_credentials>`:

```text
Sign in to the wholesaler client, then open this week's order form.

<robot_credentials>
username: example-user
password: example-password
</robot_credentials>
```

The values shown here are placeholders for the florist's actual account.